**`Agent` and the eval runner**

`Agent` spawns a subagent, and it is the wrong tool for launching the eval runner in `/claude-api hillclimb`, the loop that tunes a Claude-powered app against a fixed eval. The runner is the eval command itself and is started directly, with no subagent wrapped around it. Only one subagent exists in this loop, the analyzer. When it is useful, the main session can spawn the analyzer while the runner is still working in the background.